Complete trust in every action, connector, file, and app that a task touches is the condition for letting Claude in Chrome run with no approval pauses and no automatic review of what it does. The permission mode that works this way is "Skip all approvals" (Skip), previously labeled "Act without asking." Connector tools marked "Always ask" are the exception, since Claude is built to request approval for those each time.